**Q: We use Workforce Identity to reach Google Cloud from Claude Code. I assumed `/status` would show `accounts.google.com`, but it shows our identity provider's host, and no user name. Is the sign-in broken?**

A: The host is correct. `accounts.google.com` belongs to in-app Google sign-in. With in-app Workforce Identity sign-in, set up in the Enterprise Admin Console, the developer signs in at your identity provider, and Google Cloud exchanges the provider's ID token for a Google Cloud token. The **Google Cloud sign-in** row of `/status` in Claude Code then shows `signed in` and your identity provider's host.

The name depends on that ID token. The row adds the developer's sign-in name if the token has an `email`, `preferred_username`, `upn`, or `unique_name` claim, so check the claims that your provider issues.